**Why a higher Claude version number rarely means a bigger context window**

It is tempting to assume that each new model version accepts longer prompts than the last. Among the 18 current Claude API models, the numbers do not follow that pattern. The context window (the tokens a model can take in) is 1M for 17 of them, and those same models have a max output (the longest response) of 128K.

The 5-series accounts for 13 of these: three Claude Fable models, three Claude Mythos models, three Claude Opus models, three Claude Sonnet models and Claude Haiku 5.5. All 13 are Active at 1M context and 128K output. The Mythos three are limited to verified organizations.

Four 4.x models match those figures. Version 4.6 is current in two families, as Claude Opus 4.6 (`claude-opus-4-6`) and Claude Sonnet 4.6 (`claude-sonnet-4-6`). Versions 4.7 and 4.8 are current for Opus alone, as `claude-opus-4-7` and `claude-opus-4-8`. All four are Active.

The Sonnet family shows the flat pattern clearly. Claude Sonnet 4.6 carries the lowest number of any current Sonnet, yet its 1M window and 128K output equal those of Claude Sonnet 5 (`claude-sonnet-5`), Claude Sonnet 5.5 (`claude-sonnet-5-5`) and Claude Sonnet 5.6 (`claude-sonnet-5-6`).

Thirteen plus four leaves one model, Claude Haiku 4.5 (`claude-haiku-4-5`). Its context window is 200K, a fifth of the others, so a prompt beyond 200K tokens does not fit it. A developer holding a 300K-token prompt can send it to Claude Sonnet 4.6 or Claude Opus 4.6 as readily as to a 5-series model, as far as size is concerned, but not to Claude Haiku 4.5.

For live values, the Models API reports each model's context window as `max_input_tokens` and its output limit as `max_tokens`.